Customer-owned storage setup on AWS, within the Enterprise Frontier Safeguards (EFS) beta, opens with two steps. Step 1 updates your AWS organization's policies, and it applies only when a resource control policy (RCP) denies AWS STS actions to principals from outside the organization. Step 2 creates the Amazon S3 bucket and its KMS key. Three resources are needed in total: the bucket, the key, and IAM roles. A single CloudFormation or Terraform file builds all three, while teams using their own tooling create each one themselves.